**What's new for me: 4.7, 4.6, or 4.5 and 4.1?**

Start from the model you run today. Leaving Claude Opus 4.7 adds support for the browser use tool, which handles tasks inside webpages. Leaving Claude Opus 4.6 adds that tool and also a model that writes its own progress updates through long agentic tasks. Leaving Claude Opus 4.5 or 4.1 adds both, plus a context window that grows from 200k to 1M tokens and needs no beta header. All three gains come with Claude Opus 5.6.